**Q: Everyone at our company has an email on the same domain, but the US office uses Okta and Europe uses Microsoft Entra. Can both work for signing in to Claude?**

Yes, this is a good fit for split domains, which route one verified domain through several identity providers. The feature is in beta for parent organizations enrolled in centralized management, on Enterprise plans and Claude Platform.

Take a fictional company where everyone uses northwind.com. US staff sign in to Claude through Okta, and staff in Europe sign in through Microsoft Entra. If you set each identity provider to "Only people in its SCIM directory" (the directory is the users and groups it syncs through SCIM), users see only their own identity provider. That option needs directory sync set up for each one.